**Checking which organization gets billed**

To see whether a Claude API request is charged to the customer's side, a developer needs an organization other than the one that owns the app. In Linked billing (beta), which bills requests to a customer's Claude organization, the developer uses another organization of their own for this. It qualifies only if it pays Anthropic directly, with invoiced billing or with credit able to cover such requests. This second organization is called the test customer, and the flow is tried on it first.